Counting mistakes is how a subtitle-cleanup service measures itself: each test clip gets a tally of leftover typos. The maintainer wants a drop in that tally to look like good news when prompt versions are compared.

The hillclimb eval report colours deltas, the differences between variants, according to each metric's `better` field in `state.json` (schema `hillclimb/v2`). The field accepts `"higher"` or `"lower"`, and `"higher"` applies when nothing is written. A typo count left on the default is therefore coloured as if more typos were preferable. Declaring the direction corrects this, with no need to invert the raw numbers:

```json
{ "id": "typos_left", "label": "Typos left", "kind": "float", "better": "lower" }
```

Criteria such as accuracy, where a larger score wins, can omit `better`.